When could a given Claude model be retired, and where does it stand in its lifecycle? For Claude Sonnet 5, which is still available although migrating to Claude Sonnet 5.6 is worth considering, the answer is Active (legacy) status with retirement no sooner than June 30, 2027. A developer whose product calls several Claude models can check the same details for all of them together. Lifecycle status and retirement commitments for every Claude model appear at https://platform.claude.com/docs/en/about-claude/model-deprecations, the Claude Platform page named "Model deprecations".